**Can an embedded Zoom meeting app switch AI features on or off?**

An app that embeds a Zoom meeting cannot use the SDK to turn Smart Summary, Smart Recording or Query on, and it cannot turn them off either. It can find out whether AI Companion, Zoom's in-meeting AI feature set, is enabled and which features are available. The Zoom plugin for Claude, kept in the `anthropics/knowledge-work-plugins` repository, records this in its meeting-sdk reference as the "Read-only" limitation of the Zoom Meeting SDK.